**Turn on for all agents** is the last click in enabling risk detection, which reviews agents in self-hosted Claude Managed Agents. To reach it, select **Risk detection** in the console, click **Turn on risk detection**, and uncheck any agents that you want left out. Know what follows before you click: the first check begins immediately, the content of recent sessions goes to your inference provider, and you are billed for the calls.